Users who finish the first six sections of a trial protocol with the clinical-trial-protocol skill (anthropics/healthcare) are pointed to two next steps: reviewing the foundation and moving on to Step 3, which covers intervention details in Sections 7-8. That guidance comes in a short recap that also states the intervention's name, the protocol's version and date, completion status, the title page and finished sections, how large the foundation file is, and a DRAFT disclaimer. Claude shows this recap at the end of Step 2, in the action called "Display Summary".